Allow "Always allow" for connector tools is a Claude Team setting in Organization settings > Capabilities that applies to the unified Claude experience. When it is off, users can't choose "Always allow" for connector tools that can make changes, so Claude asks each time. Read-only tools aren't affected, and Claude might still edit a doc in Claude Docs without asking. The setting doesn't cover scheduled tasks, or tasks on a member's computer in Automatically approve mode. To limit a tool in scheduled tasks in the cloud, set that tool to Always ask or Blocked.